What should count as "done" when an agent reports that the login page works? A QA lead at a booking company asks this after seeing green checkmarks on screens that nobody had looked at. The example CLAUDE.md for Claude Code in Anthropic's repository anthropics/cwc-long-running-agents answers with a rule called "Proof before passing." Under it, a test is only "passing" after Claude has done three things:

1. Run it against the live app, with a Playwright screenshot or equivalent.
2. Opened the resulting screenshot or console log with the Read tool.
3. Confirmed that it shows what it should.

Taking a screenshot meets only the first step. For the login page, Claude still has to open the image or log and check its contents before it may treat the test as passed.